**Q: I'm new to tinydot and already have a website somewhere else. Can Claude help me bring it over, or do I have to recreate each page by hand?**

The Tinydot plugin in the Claude marketplace has a slash command for this. Its /import command imports an external website into a tinydot site, and the listing describes it as "Import an external website into a tinydot site". It is one of six commands in the plugin, alongside /customize, /draft, /edit, /review and /sites. The /draft command, by comparison, creates a single new page in a tinydot site, whereas /import is the one aimed at a website that lives outside tinydot.